**Who can change what?**

Jamal has inherited the administration of a Claude Enterprise organization from a colleague who left only an outdated spreadsheet of admins. He wants a current picture of who holds admin access through custom roles, the permission sets assigned to groups of members.

Three pages in Organization settings provide it. Organization settings > Roles shows the admin permissions that each custom role grants, so Jamal notes which roles carry any. Organization settings > Groups shows which groups are assigned to each role and who belongs to them, which turns the list of roles into a list of people. When a manager asks about one specific employee, he works in the other direction: he looks up that member's groups on Organization settings > Members, then checks the roles that those groups are assigned to.